Connecting the state of a Unity scene and its user interface to Zoom Video SDK events is one job that comes up when making a custom video session in Unity. Both that mapping and the building of custom Unity-based video session experiences are the stated purpose of one skill in the partner-built Zoom plugin for Claude, the skill called `zoom-video-sdk-unity`.